**Decision guide: which Cargo feature does my Rust project need for Claude?**

The Anthropic Rust SDK (crate `anthropic`, in beta) groups its extras into Cargo features, optional parts of the crate that you enable by name. Work through these questions to choose.

*Do you reach Claude through a cloud platform?* Five features supply those clients, and each client's module lives in `anthropic::platforms`:

| Where you call Claude | Feature | Module |
| --- | --- | --- |
| Amazon Bedrock (`bedrock-mantle`) | `bedrock` | `bedrock_mantle` |
| Amazon Bedrock (`bedrock-runtime`) | `bedrock` | `bedrock` |
| Claude Platform on AWS | `aws` | `aws` |
| Claude Models on Google Cloud (Google managed) | `vertex` | `vertex` |
| Claude Models on Google Cloud (Anthropic managed) | `google-cloud` | `google_cloud` |
| Microsoft Foundry | `foundry` | `foundry` |

*Will the program call the Admin API?* Choose `admin`, which brings that API into the SDK.

*Do you want Claude calls to show up in your traces?* Choose `opentelemetry-0_33`. The SDK then emits one span per request to the OpenTelemetry tracer provider that your application registers.

*Should tests run against a stand-in for the API?* Choose `test-util`. It provides a mock client on which you queue responses and inspect the requests that it recorded.

*Is your need missing from these questions?* The crate offers further features beyond these and beyond `schemars` and `native-tls`. Look them up in the docs.rs reference for `anthropic`, at https://docs.rs/anthropic.